# HTTP Outcomes in the Zoom REST API: Success, Server Failure and the Error Body

Anthropic's knowledge-work-plugins GitHub repository contains a partner-built Zoom plugin, a Claude plugin for planning, building and debugging Zoom integrations. Its rest-api skill includes a troubleshooting file, `common-errors.md`, which is a reference for Zoom REST API error codes, HTTP status codes and their solutions. The file sorts HTTP statuses into three families: 2XX for success, 4XX for client errors and 5XX for server errors.

Three statuses make up the success family, and each asks something different of the caller. A `200 OK` means the request succeeded and the response body should be parsed. A `201 Created` reports a new resource, whose URL is found in the `Location` header. A `204 No Content` means the request succeeded without returning a body, which the file describes as common for UPDATE and DELETE operations.

The server-error family also has three entries, and the advice for all of them involves trying again. For `500 Internal Server Error`, a Zoom server error, the file recommends retrying with exponential backoff, meaning a wait that grows after each failed attempt. For `502 Bad Gateway`, it recommends retrying after a delay. For `503 Service Unavailable`, which indicates that the Zoom service is down, it says to check status.zoom.us and retry later.

The HTTP status is only part of the information in a failure. When an API call fails, Zoom returns a JSON error response with two fields, a numeric `code` and a `message`:

```json
{
  "code": 300,
  "message": "Request Body should be a valid JSON object."
}
```

The `code` value is a Zoom error code, and `common-errors.md` lists these in a table separate from its tables of HTTP statuses.